To work out how much a sudoku-coaching app pays for Claude's reasoning, its developer subtracts a rough word-count conversion of each visible reply from the output total and calls the remainder "thinking". The result swings from day to day and he doesn't trust it.

The Claude API can meter this directly. Where a response carries the field, `usage.output_tokens_details.thinking_tokens` gives the thinking tokens, so no subtraction is needed. The field cannot be assumed on every response, so a Python pass over logged `usage` records should skip those that lack it:

```python
thinking = 0
missing = 0
for usage in logged_usage:  # one dict per request
    details = usage.get("output_tokens_details") or {}
    if "thinking_tokens" in details:
        thinking += details["thinking_tokens"]
    else:
        missing += 1
```

The total is a measurement only for the records that included the field, and `missing` shows how many did not.